**Severity versus seriousness in the clinical-trial-protocol skill**

The clinical-trial-protocol skill in Anthropic's healthcare plugin marks one distinction as important for the adverse event part of a protocol: "Severity (Grade) ≠ Seriousness (SAE)." Severity is the grade from 1 to 5 under CTCAE v5.0, the Common Terminology Criteria for Adverse Events. Seriousness is whether the event meets the criteria for a serious adverse event (SAE). The skill's example is a Grade 1 reaction requiring hospitalization, which is an SAE despite its mild grade.